**Creating, renaming and configuring a bundle for Claude Tag from Java**

Java code that needs to create or rename a bundle, or to work with its credentials and domains, depends on Anthropic Java SDK 3.27.0, which introduced that support on 2026-12-22. Read-only repositories came earlier, in 3.22.0 on 2026-12-14. All of these additions concern the resource called Claude Tag Bundles.